Cutting a match recording into highlight clips takes minutes, and a football club's media assistant should keep answering the social team meanwhile. The part-time developer has one open question: does he have to write and operate the code that passes tool calls and results back and forth?

That depends on where he uses async tools, the Claude Platform feature that lets a slow tool's result arrive later while the conversation goes on. They exist in two places.

On the Messages API, his application runs the tool loop. With a supported model such as Claude Opus 5.5, it answers the clipping call with a `tool_result` marked `status: "running"`, tracks the call, waits, and sends the outcome.

In Claude Managed Agents, Anthropic runs the tool loop for him. An existing loop points toward the Messages API, while wanting the loop run for him points toward Claude Managed Agents.